A developer at an analytics company wants Claude to call a data vendor's API from Slack. She tries to add the vendor's key for that host and gets the error `credential_host_restricted`. The channel she is configuring has no rule against the vendor.

The place to look is the organization's other Bundles. In the Claude Tag API, a beta for Claude Enterprise organizations only, a Bundle holds domain entries, which allow or block Claude's requests to named hosts. When any of the organization's Bundles blocks a host on port 443, adding a credential for that host returns this error. A block entry matches every port by default.

She can list each Bundle's entries with `client.beta.organization.claude_tag.bundles.domains.list` in the Python SDK to find the block. Credentials that already exist follow the order of precedence: a channel's Bundles come before its workspace's, and a block entry wins at the same level.